**Q: I'm new to Zoom development. People keep mentioning the "UI Toolkit". What is it, and how does it differ from using the Video SDK directly?**

A: The Zoom plugin's `ui-toolkit/web` skill describes the Zoom Video SDK UI Toolkit as a pre-built video UI library for the web that renders complete video conferencing experiences with minimal code. The difference lies in who writes the interface. Unlike the raw Video SDK, the UI Toolkit supplies a ready-to-use video interface, so you do not need to build video layouts, controls or participant management yourself. The skill sums this up as "Zero UI code."